A member who cannot share a chat artifact from Claude Desktop, while older shared links still open, may belong to an organization whose admin has switched Artifacts off. Sharing was removed for members of such organizations on 2026-08-25, in Claude Desktop v1.37937.0. Only the act of sharing was taken away, and links that already existed continued to work.